**Adding Claude to a Slack channel**

A Claude Tag mention may go unanswered because Claude isn't a member of the Slack channel. The fix is an invitation sent from the channel's main message box. A thread reply won't do, since Slack answers there with "/invite is not supported in threads. Sorry!" Two responses count as success: "Claude was added to #channel" and a note that it "is already in this channel". Once you see one, try your mention again. The command to send is:

```
/invite @Claude
```